Fine-grained tool streaming moves from a beta header to a tool-level flag once a request to Claude Sonnet 5.6 uses the computer use toolset, `computer_toolset_20260801`. Keeping the `fine-grained-tool-streaming-2025-05-14` header in that request ends in a 400 error, so remove it. Then pick out the user-defined tools that need the behavior and add `eager_input_streaming: true` to each of them. This Python line does so for a list holding only those tools:

```python
streaming_tools = [{**tool, "eager_input_streaming": True} for tool in streaming_tools]
```